**What's Emem? I saw the name while browsing Claude plugins.**

Emem is a plugin listed in the Claude marketplace, at claude.com/marketplace/plugins/emem. Its listing describes it as "Signed-in memory for AI agents, grounded in the physical world."

The rest of the description gives substance to each part of that phrase. On the signed-in side, you log in when you connect. On the memory side, the listing says you can keep notes, files and observations private to your account. On the physical-world side, it offers a world fact agent that you can ask about any place, and it says you can watch places for change. These descriptions come from Emem's own marketplace listing.